Wispr Flow, as an integration in the Claude marketplace, covers the user's calendar as well as past recordings. Under the heading "Stay on top of your calendar," its listing says that Claude can look up upcoming meetings, resolve calendar invites and help the user prepare before walking into a meeting. These abilities become available when Wispr Flow is connected to Claude.